**Some customers fix their problem themselves before a ticket ever reaches our Claude router. Is there a metric for that, and what's good?**

That is the self-service deflection rate: the percentage of potential support tickets resolved through self-service options before they enter the routing system. A higher rate indicates effective pre-routing triage, the sorting that happens upstream of the router. Aim for 20–30 percent, and know that top performers achieve 40 percent or higher. It is one of the common success criteria that can be useful whether or not an LLM such as Claude handles the routing itself.